`limit=1`, sent to the List Eligibility Lists endpoint of the Claude API's beta User Profiles API, is the way to check for a new version of an eligibility list. The endpoint returns the versions of the list named by `policy` newest first:

```
GET /v1/user_profiles/eligibility_lists
```

The caller compares the returned `id` with that of the version it holds to learn whether the newest version has changed. Only platforms that Anthropic has approved for this can make the call.